**Q: What date should I write down as the beginning of our Access Transparency history: our first Claude API call, or something else?**

Use your enrollment date. Access Transparency, which logs views of your covered content by Anthropic personnel to the Compliance API Activity Feed, covers human access to content written to the Claude API on or after the date your organization enrolled. There might also be a delay of up to 2 hours between enabling the feature and content being covered.

Content written earlier is in a different position. You might see `anthropic_access` events for it, but the feature is not guaranteed to be retroactive, so a lack of events for pre-enrollment content does not establish that nobody viewed it.